Telemetry for the Claude apps gateway changed in two ways in Claude Code 2.1.265. What Claude Desktop and Cowork send through a gateway now carries `user.email` and `user.groups`, as terminal sessions' telemetry does. And gateway sessions can bypass the gateway's relay, exporting OpenTelemetry straight to a collector; the relay stays in use for any session that has no collector named. The gateway's managed settings name that collector in `OTEL_EXPORTER_OTLP_ENDPOINT`.